Suppose an organizer needs 200 webinar sign-ups by May 6. Asking only for the invite to be written is a single task. Asking for the sign-up count every morning turns the request into a routine. Naming the target and date, requesting a plan for materials, promotion and follow-up, and asking for a morning check with next steps worked out when the count is low makes it a long-standing goal. Delegation to the proactive agent Claude Duet can expand along exactly this path, from one ask to a routine to a goal.